Two prerequisites of workload authorization grants (WAG) concern the MCP server. First, the server must support WAG. Its documentation is the place to confirm this, and if you operate the server, accepting the grants is something you set up yourself. Second, your agent must declare that server among its MCP servers. WAG is the Claude Managed Agents feature, in beta on the Claude API and available by request, that lets an agent call an MCP server under its own identity.